**Q: Quickest way to dump the raw requests from an Agent SDK session to disk?**

Set `OTEL_LOG_RAW_API_BODIES` to `file:<dir>`, replacing `<dir>` with a directory path. Claude Code then writes the body of each request it sends into that directory.

For example, this value sends the bodies to a folder called `request-logs`:

```text
OTEL_LOG_RAW_API_BODIES=file:request-logs
```

This is useful because the Claude Agent SDK message stream omits system reminders, the context Claude Code adds to the conversation, such as CLAUDE.md contents. The logged bodies do contain them, in the `messages` array. If you pass environment variables through the TypeScript SDK's `env` option, spread `process.env` into it, because `env` replaces the inherited environment.